**Q: We use Claude Platform on AWS. I figured I could look up a model with the usual api.anthropic.com curl and a bearer key. Does it change?**

It does. On Claude Platform on AWS, the beta Get a Model request goes to a regional host and is signed with your AWS credentials through curl's `--aws-sigv4` option:

```bash
curl https://aws-external-anthropic.$AWS_REGION.api.aws/v1/models/$MODEL_ID \
    -H 'anthropic-version: 2026-10-21' \
    --aws-sigv4 "aws:amz:$AWS_REGION:aws-external-anthropic" \
    --user "$AWS_ACCESS_KEY_ID:$AWS_SECRET_ACCESS_KEY" \
    -H "x-amz-security-token: $AWS_SESSION_TOKEN" \
    -H "anthropic-workspace-id: $ANTHROPIC_AWS_WORKSPACE_ID"
```

The region appears twice, in the hostname and in the signing string. Your access key ID and secret go in `--user`, the session token in `x-amz-security-token`, and the workspace ID in `anthropic-workspace-id`. The path still ends in `/v1/models/$MODEL_ID`.